Nkechi leads a four-person Node.js team. She wants test and build scripts to run freely in Claude Code, pushes to wait for a person, and env files left unread. Permission rules in the committed `.claude/settings.json` express all three:

```json
{
  "permissions": {
    "allow": ["Bash(npm run *)"],
    "ask": ["Bash(git push *)"],
    "deny": ["Read(./.env)", "Read(./.env.*)", "Read(./secrets/**)"]
  }
}
```

The `allow` rule runs npm scripts without asking, once each person trusts the folder itself. The `ask` rule confirms before git pushes, and the `deny` rules block reads of env files and the secrets folder; both kinds apply trusted or not.

Rules match the command and path as written. `Bash(git push *)` doesn't match `git -C . push`. Some Bash commands can still read a file that a `Read` deny rule covers, such as `grep -r` run from the directory that contains the file.